A session-only plugin in Claude Code is one loaded with `--plugin-dir` or `--plugin-url`. If its name matches an installed plugin, the session-only copy wins for that session and the installed one is skipped. Two exceptions make the installed copy load instead: managed settings lock that plugin name, or you disabled the session-only copy with this command:

```bash
claude plugin disable <name>@inline
```